**Reusing a Claude Tag channel block for another team's channel**

> Support handed their Claude setup to the billing team. I'll edit the `slack` IDs in the existing block, and surely Terraform updates it in place?

Don't do that, because it isn't an in-place update. Pointing `slack` on an existing `anthropic_beta_claude_tag_slack_channel` resource at a different channel is a channel replacement. With deletion protection turned off, the replacement removes the original channel from Claude Tag (Claude in Slack) and deletes its sessions and memory. Nothing undoes this, so the support channel's sessions and memory would be gone for good.

This concerns Anthropic's Terraform provider, which calls the Claude Tag API, a beta offered only to Claude Enterprise organizations.